An MCP server that needs a login raises the question of where the token goes in Claude Managed Agents. The agent definition has no place for it, because an entry in `mcp_servers` holds just `type`, `name` and `url`. The secret is stored separately and linked per session, and if it is an OAuth credential, Anthropic renews the token on its own from the saved refresh token. That store is a vault: `client.beta.vaults.credentials.create` (in the SDK's beta namespace) adds the credential, and `vault_ids` attaches the vault to a session.